**Q: How do I tell whether the Zoom plugin's Electron Meeting Embed use case fits my project? We're still scoping and I don't want to go down the wrong path.**

The partner-built Zoom plugin for Claude gives three signs that its Electron Meeting Embed use case applies. First, you ship a desktop app made with Electron. Second, you need native-like meeting controls as part of your app's workflows. Third, you need meeting modules that go beyond basic join and leave, and the examples it names are recording, participants, share and raw data. A team building an Electron desktop product that must record meetings and manage participants from its own interface matches that description.